Before recommending a research-planning aid to his institute, a training coordinator wants to know how it treats users, whether it checks the literature, and whether people leave with something written.

The scientific-problem-selection skill, in the Bio-Research plugin of Anthropic's knowledge-work-plugins GitHub repository, lists seven design principles that answer him. Conversational entry meets users where they are with three clear starting points. Thoughtful interaction means asking clarifying questions, with low confidence prompting additional input. Literature integration uses PubMed searches at strategic points for validation. Concrete outputs means that every component skill produces tangible 1-2 page documents. Building specificity lets detail emerge progressively through targeted questions. Flexibility lets the skills work independently, sequentially or iteratively. Scientific rigor asks that claims about generality and feasibility be evidence-based.